# Reviewing a Python builder for `tool_result` blocks (Claude Messages API)

A teammate submitted this plain-dictionary helper for async tools, the feature in which an application marks a slow call `running` and sends its output later in another `tool_result`, called a late result.

```python
def build_result(tool_use_id, status, output):
    return {"type": "tool_result", "tool_use_id": tool_use_id,
            "status": status, "is_error": status == "failed",
            "content": output}
```

**Both fields are always present.** `status` and `is_error` can't share a block. The successful path is affected too, since `is_error: false` counts.

**Failures may be blank.** A crashed job can produce an empty string. The `content` of a `failed` result has to be non-empty text, exactly as with `is_error: true`.

**The first running result passes `output` through.** Partial logs from an outside service would land there. Content resembling a final outcome can lead Claude to treat the call as finished, and text from sources outside our control belongs out of that first result. Keep it short and move the output to late results.

**The batch job imports this helper.** Batch processing permits no `status` field on a `tool_result`, so that path needs its own builder.

```python
def started(tool_use_id, job_id):
    return {"type": "tool_result", "tool_use_id": tool_use_id, "status": "running",
            "content": f"Job {job_id} is still running."}

def failed(tool_use_id, message):
    return {"type": "tool_result", "tool_use_id": tool_use_id, "status": "failed",
            "content": message or "The job failed with no message."}

def failed_in_batch(tool_use_id, message):
    return {"type": "tool_result", "tool_use_id": tool_use_id, "is_error": True,
            "content": message or "The job failed with no message."}
```

Requests that contain the block from `started` also need the wait tool, `{ "type": "wait_20261101", "name": "wait" }`, in `tools`.